# Worked Example: Tracing a Request Through `ZoomAuth`

For backend services that need no user interaction, the Zoom plugin's Authentication Guide (in Anthropic's knowledge-work-plugins repository) recommends Server-to-Server OAuth; User OAuth 2.0 is the alternative for apps acting on behalf of individual users. The guide's Node.js example wraps the server-side method in an axios-based class named `ZoomAuth`, constructed from the environment variables `ZOOM_ACCOUNT_ID`, `ZOOM_CLIENT_ID` and `ZOOM_CLIENT_SECRET`.

```javascript
async getAccessToken() {
  // Return cached token if still valid
  if (this.token && this.tokenExpiry > Date.now() + 60000) {
    return this.token;
  }

  const credentials = Buffer.from(
    `${this.clientId}:${this.clientSecret}`
  ).toString('base64');

  const response = await axios.post(
    'https://zoom.us/oauth/token',
    `grant_type=account_credentials&account_id=${this.accountId}`,
    {
      headers: {
        'Authorization': `Basic ${credentials}`,
        'Content-Type': 'application/x-www-form-urlencoded'
      }
    }
  );

  this.token = response.data.access_token;
  this.tokenExpiry = Date.now() + (response.data.expires_in * 1000);

  return this.token;
}
```

Suppose a script runs `zoom.apiRequest('GET', '/users')` for the first time. The `apiRequest` method calls `getAccessToken` first, and since nothing is cached, the class POSTs the `account_credentials` grant to `https://zoom.us/oauth/token` with Basic authorization. It saves the token and sets the expiry to the current time plus `expires_in` multiplied by 1000. The request then goes to `https://api.zoom.us/v2/users` carrying `Authorization: Bearer {token}` and `Content-Type: application/json`.

Ten minutes later, a second call finds a token issued for 3600 seconds with well over a minute remaining, so the cached value is reused. A call made when only 45 seconds remain fails the `Date.now() + 60000` check, and the class fetches a fresh token before contacting the API.